Without programmatic access, an MCP tunnel (Claude Platform research preview) gets its token and server certificate from two Kubernetes Secrets that the operator creates. Anthropic's Helm chart version 2.1.0 reads exactly three keys: `tunnel-token` from one Secret, `tls.crt` and `tls.key` from the other.

```bash
kubectl -n mcp-tunnel create secret generic mcp-tunnel-token \
  --from-literal=tunnel-token='eyJ...'
kubectl -n mcp-tunnel create secret generic mcp-tunnel-cert \
  --from-file=tls.crt=data/tls.crt \
  --from-file=tls.key=data/tls.key
```

Those keys cannot be renamed, but the Secrets can. Whatever names are chosen go into `values.yaml` as `external.tunnelTokenSecretName` for the token and `external.serverCertSecretName` for the certificate.